**Q: Could you give me a concrete example of Claude using an MCP tool through a client? The abstract descriptions aren't clicking for me.**

The Claude Academy course "Building with the Claude API" has one. Its Model Context Protocol (MCP) server offers the tools `read_doc_contents` and `edit_document`, and the application reaches that server through an MCP client. A user asks, "What is the contents of the report.pdf document?" The application sends the question to Claude with the tools it fetched through the client. Claude decides to use `read_doc_contents`, the application executes that tool through the MCP client, and the result goes back to Claude. The user then gets information about the 20m condenser tower document that was set up in the course's server.